Read-only analysis is the first of the slash command patterns in the command-development skill of Anthropic's plugin-dev plugin for Claude Code. Its frontmatter lists only the Read and Grep tools under `allowed-tools`, and its body instructs Claude to analyze without making modifications:

```markdown
---
allowed-tools: Read, Grep
---

Analyze but don't modify...
```

The skill recommends this shape for code review, documentation and analysis.